**Q: Agentic coding and security: net good or net bad, per Anthropic?**

Trend 8 of Anthropic's 2026 Agentic Coding Trends Report says it cuts both ways, describing agentic coding as "transforming security in two directions at once." On the defensive side, building security into products becomes easier as models become more powerful and better aligned. On the offensive side, the same capabilities that help defenders can also help attackers scale their efforts. The trend's title carries both halves: "Agentic coding improves security defenses—but also offensive uses." The report's own verdict is that the balance favors prepared organizations.